**Can `max_tokens` or `effort` change in the middle of a conversation with thinking?**

A developer who raises `max_tokens` on one turn, or adjusts `effort`, `tool_choice`, `metadata`, `thinking.display`, or `model`, may wonder whether earlier thinking blocks now count as tied to different content. On Claude API models with preserved thinking, for example Claude Fable 5.2 and Claude Haiku 5.5, the test for changed content ignores these parameters. It looks at three things: the `system` prompt, the `tools` list, and the messages. That test is called the prefix check, and a parameter edit doesn't fail it.